If a variant scores 8 and 6 on two repetitions of a case and the reference scores 5 and 5, that case contributes a single difference of 7 minus 5, or 2. A hillclimb eval report (claude-api skill, state schema v2) repeats this for every case that both variants have, skipping cases found in only one. The average of those differences becomes `mean`, the confidence interval is taken over the same differences, and their case count becomes `n`. The result is a `PairedDelta`.